A Claude Code cloud session can hand the review of Claude's actions to a classifier so that you aren't asked. The permission mode that does this is Auto. If it's absent from the choices, your organization has turned off auto mode. If claude.ai/code shows it grayed out, switch the session to a model that supports auto mode.